A co-founder of a six-person logistics startup has just been given the go-ahead to bring an AI teammate into the company's Slack. She looks at dozens of channels and cannot decide where it should go on day one.

Anthropic published "The Claude Tag guide for startups" on November 13, 2026 to help with this decision. Claude Tag is the product that a team uses by adding @Claude to a Slack channel. Michael Segner and Jacqueline Wibowo wrote the guide, and they say that one of the most frequent questions from startup teams new to the product is "which channels should I add Claude to first?" To help answer it, they spoke with eight high-growth startups about how Claude Tag works inside their teams. The co-founder can read the use cases, channels and collective insights that came up most often, then pick a starting point.